Halfway through his reading, a doctoral student named Idris has a hunch: newer studies in his set seem to look at one mechanism, while older ones looked at another. He would like to put that sentence in his introduction, but he may simply be remembering the papers that fit.

He can ask Claude to validate the claim in the same conversation where they planned the literature review. Claude tests whether the pattern holds across the full set of papers, analyzes whether the trend is real or coincidental, and identifies exceptions or contradictions. A prompt of this form works:

```
I want to say most recent studies focus on X while older ones focused on Y. Does this hold across these papers, or are there contradictions? Help me understand why or why not, and flag any papers that contradict this pattern.
```